The Remember plugin for Claude Code condenses its stored session summaries on two schedules. Hourly compression consolidates entries from the same day. Daily consolidation then organizes everything into two kinds of files: "recent" files, which cover 7 days, and "archive" files, which hold older material. Both steps are part of the plugin's layered memory pipeline.